Suppose a business invoices in GBP but receives a Stripe payout in EUR. Skills in Anthropic's Small Business plugin display that payout in euros and name the settlement currency; a silent conversion to pounds is not permitted. The same treatment covers any processor settling in a different currency. Amounts otherwise come out in the business's stored currency, which the plugin's currency and locale rule identifies as the `Currency` field.